`BetaAcademyEnrollmentActor` is a type that belongs to the Claude API's beta Academy Enrollments, the records that show organization members' progress in Claude Academy courses. It has a single variant, `BetaAcademyEnrollmentUserActor`. The API reference writes the definition with no alternatives:

```
BetaAcademyEnrollmentActor = BetaAcademyEnrollmentUserActor
```